No client-side validation stops an incomplete request in the Anthropic Go SDK: required fields in the body or query are not checked before sending. Consider this call, which goes out as written:

```go
message, err := client.Messages.New(context.TODO(), anthropic.MessageNewParams{
	Model: anthropic.ModelClaudeOpus5_6,
	Messages: []anthropic.MessageParam{
		anthropic.NewUserMessage(anthropic.NewTextBlock("What is a quaternion?")),
	},
})
```

One required field was never assigned, so the SDK sends its zero value, `0`. That is a value the Claude API can accept, and the response can then contain no output. The missing field is `MaxTokens`.